**How to Begin with the SEO & GEO & AEO Optimizer - Automations.app Plugin**

These steps follow the claude.com marketplace listing for the plugin "SEO & GEO & AEO Optimizer - Automations.app". The listing itself fixes only one sequence: the audit comes first and the skills come after it.

**Step 1: Run the audit.** Go to https://automations.app/seo-optimizer/ for a website audit. The listing describes this audit as free and recommends it as the starting point.

**Step 2: Move on to the skills.** With the audit done, use the plugin's 19 skills. For the technical side of a website, the listing says that the plugin checks the following items, glossed here by their usual meanings:

- robots.txt, the file that tells crawlers which parts of a site they may visit
- sitemaps, which list a site's pages
- indexing, the inclusion of pages in a search engine's index
- canonicals, which mark the preferred address for a page
- site speed
- schema, the structured markup that describes a page's content

**Step 3: Decide whether to use the Poptin guidance.** This part is optional. The listing states that the guidance helps with two things: capturing leads and following up with subscribers. The follow-up it describes applies to subscribers who have opted in. A user who wants only the technical checks can leave the Poptin guidance aside.